An internal tool refactors a company's billing scripts. Its author wants the agent to lay out its intended steps before changing any file. In the Claude Agent SDK version, plan mode provided that behavior, and the author is now moving the tool to Claude Managed Agents, the beta service in which Anthropic runs the agent loop.

Plan mode is one of the SDK features that become the client's responsibility after this migration. The replacement uses two sessions, where a session is a run of the agent that stores its history server-side. The client first runs a planning-only session to produce the plan. It then runs a second session to carry out that plan. Each is created with `POST /v1/sessions`, which is `client.beta.sessions.create()` in the Python SDK. The agent and environment are created once and can be reused across sessions.